**We allow HTTPS to github.com, yet one plugin in Claude Desktop on 3P never auto-updates. Its marketplace entry is just `owner/repo`. What am I missing?**

SSH access. When a marketplace identifies a plugin by nothing more than a GitHub `owner/repo` name, Claude Code in Claude Desktop on third-party (3P) updates that plugin over SSH only, so an HTTPS rule for `github.com` doesn't cover it.

Two things have to be in place: the perimeter firewall must allow port 22 to `github.com`, and the device must have SSH set up for GitHub. While the host is blocked, sessions start as usual, and the plugin remains at the version that's installed. Addresses that start with `https://` behave differently and update over HTTPS.